**What problem do "refusal fallbacks" actually solve?**

*Saw the term in a pull request for our Fable integration. Can someone explain it simply?*

Safety classifiers on `claude-fable-5-2` (Claude Fable 5.2) may decline a request. The Claude API reports that as HTTP 200 with `stop_reason: "refusal"`, and with no further setup the request simply stops there. Refusal fallbacks give it somewhere to go: after a policy decline, the API re-runs the same request on a fallback model you name, inside the same call. The feature is opt-in and needs both the `fallbacks` parameter and its beta header, `anthropic-beta: server-side-fallback-2026-07-01`. The fallback model can refuse too. The Batches API rejects the parameter, Amazon Bedrock, Vertex AI and Microsoft Foundry lack it, and it isn't listed for Claude Platform on AWS.